Query placement affects results in long context prompting, which means prompting Claude with large documents or data-rich inputs of 20k+ tokens. Putting the query at the end of the prompt can improve response quality by up to 30 percent in tests. The benefit shows especially with complex, multidocument inputs. The advice applies to current Claude models, including Claude 4.6 and later models and Claude Haiku 4.5.